Three steps put names on a monthly cost report by project from the Usage and Cost Analytics API (beta, Claude Enterprise only). First, ask the Claude Enterprise Analytics API for the same month as the report, through Get Chat Project Usage or Get Project Usage. November 2026 looks like this, with an end date that isn't included in the range:

```
starting_date=2026-11-01
ending_date=2026-12-01
```

Second, find the record whose `project_id` equals the report row's `claude_project_id`. Third, read that record's `project_name`, allowing for projects where the name is missing.